Netomi works with the two largest airlines in the world, according to its President, Justin Wexler. For one of the two, he said, Netomi handles about 6.4 million chat visits a year, compared with more than 2.2 billion visits across that airline's digital experiences. Wexler cited the gap to ask why frontier intelligence should be limited to a corner of the website when it could shape the whole experience.